When a file attached to a Claude Managed Agents session is no longer wanted there, Ruby code can detach it. The argument order differs from that of `resources.add`, which leads with the session ID. For detaching, the resource's own ID goes first, and the session is named by keyword as `session_id:`. The Ruby SDK call with this shape is `client.beta.sessions.resources.delete`.

```ruby
resource = client.beta.sessions.resources.add(session.id, type: "file", file_id: file.id)
client.beta.sessions.resources.delete(resource.id, session_id: session.id)
```